# Briefing: Tone Settings for Sales Content in Brand Voice

In the enforcement model of Brand Voice, a Tribe AI plugin for Claude Cowork, tone is how a brand speaks in a given moment. It consists of formality, energy and technical depth, and it adapts to context much as a person speaks differently to a friend, a CEO or a large audience. The plugin's Tone-by-Context Matrix gives settings and a key principle for each context. Five of its contexts are covered here.

- **Cold outreach** takes Medium formality, High energy and Low technical depth. The principle is "Hook fast, earn attention".
- **Discovery calls** take Medium formality, Medium-High energy and Medium technical depth. The principle is "Ask more than tell".
- **Demos and presentations** take Medium-High formality, High energy and High technical depth. The principle is "Show, don't just describe".
- **Enterprise proposals** take High formality, Medium energy and High technical depth. The principle is "ROI and precision".
- **Follow-up emails** take Medium formality, Medium energy and Low-Medium technical depth. The principle is "Add new value each touch".

Technical depth, the amount of domain expertise or detail included, spans its full range across these five. The plugin defines Low as outcome-focused and free of jargon, with benefits placed over features, and assigns it to executive audiences, cold outreach and social media. Medium explains industry terms when needed and fits mixed audiences, product demos and mid-funnel content. High brings technical terminology, architecture details and specs for technical audiences, implementation proposals and API docs.